1024 characters is the maximum length for the description of a Claude skill. Builders may also define their own custom metadata fields, and values can be strings, numbers, booleans, lists or objects, since all standard YAML types are accepted. These permissions appear under "Allowed" in the security notes on YAML frontmatter in Anthropic's Complete Guide to Building Skills for Claude.